Deploying with a gap is the ordinary way to roll out an edit to a Claude Enterprise MCP tunnel on Docker Compose. It is also the fallback when an install misses any one of the four preconditions for a no-gap change, the method that runs a second Compose project beside the first. It recreates both containers together, from the install's deployment directory:

```bash
docker compose stop tunnel-client &&
  docker compose up -d --force-recreate mcp-proxy tunnel-client &&
  sleep 5 && docker compose logs mcp-proxy
```

The gap is the period in which the host accepts no new requests. It lasts until the open calls have finished and the new tunnel client has connected.